**Q: My spreadsheet predicts that adding a prefetch step makes our Claude API feature faster. Can I ship on the math alone?**

Not yet. The usual estimate is task time = calls × time to first token + output tokens ÷ output speed + everything else, where the last term is time outside the model. That equation is first-order. It is good for deciding which changes to try first, but it doesn't deliver the verdict on any of them.

Prefetching is a case it can miss: a prefetch may delay the first token, and that shows up only in measurement. A smaller model that finishes later than the one it replaced is hidden in the same way. Time the current setup beside the change, on the same tasks and from the same client.